**Guarding databases, APIs and deployments in Claude Code**

A change to a database, a call to an API or a deployment reaches a remote system, and Claude Code has no checkpoint for that kind of action. Pressing `Esc` twice rewinds file changes only. Since the checkpoint undo mechanism doesn't apply, control over remote actions comes from deciding what Claude is allowed to do without asking. The tools for that are the permission mode you choose and the permission rules you set.